A student wrote his first script with the Claude Agent SDK and passed no settings about tool approval at all. Now he wants to know how cautious the agent will be before he points it at his coursework folder.

With Claude Code v2.1.302 or later, an Agent SDK app starts in the `default` permission mode, the standard behavior with no mode-based auto-approvals. Two things change that starting point: the app sets a permission mode itself, or it receives one from `permissions.defaultMode` in its settings files. So he should check whether any settings file his app reads defines `permissions.defaultMode`. If none does, he is in `default`, where Claude Code denies any tool call needing approval unless an allow rule, hook, `canUseTool` callback, or permission prompt tool approves it. To state the mode explicitly in Python, he passes `ClaudeAgentOptions(permission_mode="default")`.